**Calling List External Keys with curl**

List External Keys on the Claude API can be called with curl at `https://api.anthropic.com/v1/organizations/external_keys`. The request authenticates with a bearer token: the `Authorization` header carries `Bearer` followed by the API key, which is read here from the `ANTHROPIC_API_KEY` environment variable. The command also sends the optional `anthropic-version` header, and the response lists the external key configs in the caller's organization.

```bash
curl https://api.anthropic.com/v1/organizations/external_keys \
    -H 'anthropic-version: 2026-10-21' \
    -H "Authorization: Bearer $ANTHROPIC_API_KEY"
```